# Decision guide: a DM or a channel of your own in Claude Tag

Claude Tag, the Claude you address as `@Claude` in Slack, gives you two places to work alone with Claude: a one-to-one direct message, or a Slack channel whose only members are you and Claude. Such a channel works like any other channel. It is a home for work that fits no particular team's channel, such as half-formed questions, personal digests, and things you said you'd do.

The two surfaces run on different accounts.

| Question | One-to-one DM | Your own channel |
|---|---|---|
| Which connections are used? | Your own claude.ai connectors | The connections an admin set for the channel |
| Who is billed for usage? | Your seat | The organization |
| What is remembered? | The work sits outside channel and workspace memory | What Claude learns accumulates as channel memory, which later threads build on |

Work done in a DM is attributed to you, with one exception: pull requests are authored by the Claude GitHub App. On the channel side, Routines can post there on a schedule.

**Choose the DM when:**

- the task is personal and relies on your own connections, or
- the data shouldn't run through a shared channel connection.

**Choose your own channel when:**

- the work is standing work, such as a recurring digest, or
- you might later hand the work off or show it to someone.

For example, a personal task that depends on a connector in your claude.ai account goes in the DM. A rough question about a product problem that could grow into a team task goes in your channel, where the thread is ready to pass to a teammate.